Amazon Bedrock offers an additional computer use option for Claude Haiku 5.5: the `computer_20251124` tool, sent with the `computer-use-2025-11-24` beta header. It is accepted there alongside `computer_toolset_20260801`, the toolset through which Claude Haiku 5.5 supports computer use. The extra option does not extend to `computer_20250124`, the Claude Haiku 4.5 tool, which returns a 400 error when declared in a request to Claude Haiku 5.5.